A small company runs a recipe-planning app that calls Claude through Microsoft Foundry. Its finance lead asks the developer where the charges will show up, how often they arrive, and what unit to expect on the statement.

Claude in Microsoft Foundry bills through the Azure Marketplace, so the charges land on the company's Azure bill. Usage is denominated in Claude Consumption Units, abbreviated CCUs. Metering happens hourly, and invoicing happens monthly in arrears, meaning that each invoice covers usage that has already taken place.

The developer can therefore tell finance three things: look at the Azure bill, expect a monthly invoice after the usage occurs, and read the Claude usage in CCUs. The CCU price, the conversion mechanics and the per-model token rates are published in Anthropic's pricing for Claude in Microsoft Foundry.